**How to prepare for a run of ppt-template**

The ppt-template slash command belongs to the financial-analysis plugin in Anthropic's repository anthropics/financial-services. It builds a reusable PPT template skill from a PowerPoint template, and it needs three pieces of input from you. Having them ready before you start means you can answer Claude's questions at once.

1. **Locate the template file.** The command's argument is the path to a .pptx or .potx file. Choose a file that contains the slide layouts and the branding you want to use.

2. **Pass the path, or expect to be asked.** When you start the command without a file, it instructs Claude to request one in these words: "Please provide the path to your PowerPoint template file (.pptx or .potx)".

3. **Decide on a name.** Claude is told to collect the company or template name, and that name is used for naming the new skill.

4. **List your primary use cases.** The command has Claude gather the main purposes of the template. Pitch decks, board materials and client presentations are the examples it gives, and the list is open to others.

The name and the use cases are gathered before the skill workflow is executed, so both are known when Claude begins analyzing the template and generating the skill. For its work, the command is allowed four tools, declared in its front matter:

```yaml
allowed-tools: ["Read", "Write", "Bash", "Glob"]
```